A retired engineer works through olympiad problems as a hobby and posts his write-ups for a local puzzle club. His worry about asking an AI tool for help is being handed a confident solution that is wrong. He would prefer to hear that the problem was not solved.

Math Olympiad, a Claude marketplace plugin for competition math such as IMO, Putnam and USAMO problems, states a preference that matches his. Its listing says "Calibrated abstention over bluffing." To abstain is to hold back an answer, and calibrated means that the holding back tracks how well supported the answer is. Bluffing is presenting a solution with confidence it has not earned. This is the listing's own claim about the plugin, and it appears alongside a description of fresh-context verifiers that attack proofs.